**Product creation in Claude's Squarespace plugin is one generic tool, correct?**

No, the Squarespace plugin for Claude has three product-creation tools, one for each product type:

- `squarespace_create_physical_product` for physical products
- `squarespace_create_service_product` for services
- `squarespace_create_gift_card_product` for gift cards

The split by type shows up only in the names of the creation tools. The plugin's other product tools, `squarespace_get_product`, `squarespace_query_products` and `squarespace_update_product`, have no product type in their names. Together the two groups make six product tools in the plugin's Claude marketplace listing.